A customer success manager hears that one internal component is failing. Her company models its services, teams and customers in incident.io, and she wants to understand how those records point to one another, so she can see what is connected to the failing piece.

The catalog skill in the incident.io plugin for Claude covers this area. The catalog is an organisation's model of itself inside incident.io. According to the plugin's marketplace listing, the skill covers the catalog's types and entries: services, teams, components, customers, users and whatever else the organisation models. It also covers the attributes of those types and entries and the references between them. The references are the part the manager cares about, since they link one record to another. She can ask Claude about the component's entry, its attributes and what it references.